Henrik administers software for a company with finance, legal and marketing departments. Before rolling out an AI that acts on files, he wants to decide which teams get it, keep spending in bounds and let the security group see what it does.

Claude Cowork, Anthropic's product for handing tasks to Claude, gives admins on Teams and Enterprise controls that match those needs. Admins set access by team, manage spend limits and control tool permissions by department, so Henrik can handle the finance department's tool permissions separately from marketing's. For visibility, Cowork activity streams through OpenTelemetry to the organization's SIEM, the security information and event management system that the security group uses.